A small vendor sells a reporting add-on to law firms, some on usage-based Claude Enterprise plans and others on seat-based ones. Its developer must decide which screens to promise to every customer and which need a caveat.

With the Claude Enterprise Analytics API, the dividing line is the plan type. Engagement and adoption data is available on all Enterprise plans, so screens for user activity, active users, and project, skill, and connector usage suit every firm. The cost and usage endpoints, which report per-user and organization-level token usage and cost over time, apply to usage-based Enterprise plans. For a seat-based plan they reflect usage credits only, and the screen's label should say so.

Those cost and usage report endpoints are also legacy, though still supported. For a new integration, the Usage and Cost Analytics API is the one to use.